Since the thing being created is an agent, a developer new to Claude Managed Agents might expect its settings to go under a key with that label. The request has no such layer. This body has the wrong shape:

```json
{"agent": {"name": "Triage bot", "model": "claude-opus-5-6"}}
```

Removing the wrapper gives the correct one:

```json
{"name": "Triage bot", "model": "claude-opus-5-6"}
```

The system prompt (`system`), the `tools` array and the other agent fields join at that same outer level, which is why the agent API is described as flat.